**Validation error when my tool returns search results plus a summary line**

*User messages in the Claude API let me mix block types freely, so I assumed tool results do too. My tool returns two `search_result` blocks and a text block saying how many hits it found. Why is the request failing?*

That assumption holds for the top level of user messages only. A `tool_result`, the block in which your application hands a tool's output back to Claude, is stricter: once its content array contains a single `search_result`, every other block in that array has to be a `search_result` too. Your text block breaks the rule, and any combination of search results with another block type in one tool result produces a validation error. Remove the standalone text block, or move it into the `content` array of one of the search results.